**Q: Getting `The account linked to this API key does not have permission for this endpoint.` on a Messages call. Bad key?**

The cause is a role. The Claude API sends this kind of message with a 403 `permission_error` when the owner of the Developer API key holds a role, in the workspace named by the `anthropic-workspace-id` header, that doesn't allow the request. A personal key acts as you with your roles, and a service account key acts as its service account.

For Messages requests, Workspace User and Workspace Billing are examples of roles that fail, because neither can send them. Look up the role that the key's owner has in that particular workspace. If it is one of those two, ask an organization admin about changing it.